"Will nudging it to talk make the listings worse?" asks the owner of an online furniture store. Her agent fills in product descriptions on Claude Sonnet 5.5 at `low` effort, with no way to message her mid-turn, and a developer wants to add a reminder after long silences.

The documented result comes with conditions. At `high` effort, when the model has a tool for messaging the user, the reminder brings more frequent updates and shortens the longest silences, with no measurable change in task quality. Her current setup meets neither condition.

To match them, run at `high` effort and declare a message-sending tool in the session's first request. Then send the reminder as a turn-scoped system message (in beta) after several silent tool-calling steps, for example five, and stop after two or three if the turn stays quiet.